**Serving a protected Python MCP server on port 3000**

OAuth authorization in the Model Context Protocol (MCP) applies to HTTP-based transports, so a token-protected server written with the Python SDK listens over HTTP. To make one reachable at `http://localhost:3000/mcp`, save it as `server.py` and run:

```bash
python server.py
```

An unreachable authorization server ends the process, because the example verifier downloads metadata during startup. The transport, Streamable HTTP, and the port are chosen by the `run` method of the `MCPServer` object, named `mcp` here:

```python
if __name__ == "__main__":
    mcp.run(transport="streamable-http", port=3000)
```